`max_tokens: 0`, the setting used for prompt cache keep-alive calls on the Claude Messages API, is rejected in combination with `thinking.type: "enabled"`, structured outputs, or a forced tool choice. Workloads that use any of these should buy the 1-hour cache duration. The default adaptive thinking on Claude Fable 5.1 and Claude Fable 5.2 is accepted. A top-level `compaction` parameter causes rejection as well, so a request from compaction on demand must never be re-sent as a keep-alive.